Pattern C is the hybrid enterprise AI architecture in the "APIs vs MCP Routing" guide of the partner-built Zoom plugin for Claude. It assigns work to plugin skills in three steps:

1. `zoom-rest-api` handles provisioning, policy/configuration and scheduled ingestion jobs.
2. `zoom-webhooks` or `zoom-websockets` handles event ingestion.
3. `zoom-mcp` exposes curated higher-level tools, over MCP (Model Context Protocol), for AI Companion or external agents.